Eleven minutes is how long a side question can stay unanswered in a non-interactive Claude Code session before it comes back with a timeout error. This limit applies to questions asked with `/btw`, and it was introduced in Claude Code 2.1.299, which was released on October 14, 2026.